**Q: Inside Excel vs. generating a file: how does the comps-analysis skill say to write formulas in each?**

A: The comps-analysis skill in anthropics/financial-services distinguishes two environments. When Claude runs inside Excel as an Office Add-in, it is told to use Office JS directly through `Excel.run(async (context) => {...})`, write formulas via `range.formulas` rather than `range.values`, and set colors and fonts with `range.format.*`:

```js
range.formulas = [["=E7/C7"]]
```

No separate recalc step is needed there, because Excel handles it natively. For a standalone .xlsx file, the skill tells Claude to use Python with openpyxl and assign formula strings:

```python
cell.value = "=E7/C7"
```

The skill says the principles are the same either way and only the API calls are translated.